New conversations, visitor messages, assignments, resolutions and human handoff requests are examples of events that arrive as incoming callbacks from Chatway MCP Events. Subscribing to those events and handling the callbacks is the role of one skill in Shopify Customer Support by Chatway, a plugin in the Claude marketplace. Its identifier is `chatway-real-time-events`.